Each month a finance analyst asks a Java developer for Claude spending broken down several ways, including by parent organization. The developer's export job still calls the older reports and regroups the rows in a spreadsheet macro.

The Anthropic Java SDK covers this in two steps. Version 3.2.0 (2026-10-23) added usage and cost reports by dimension and marked the older reports as legacy. Version 3.7.0 (2026-11-09) then added parent organization filtering and grouping to the usage and cost reports. The developer should therefore use 3.7.0 or later, move the job from the legacy reports to the reports by dimension, and request the parent organization filter or grouping there instead of running the macro.

Version 3.2.0 also added support for message threads, a separate feature that becomes available to the team's Java code through the same upgrade.